**Q: I've only just started building with Claude. My impression is that Code with Claude is strictly for advanced engineers and a beginner would find nothing at their level. Is that fair?**

No, that impression is mistaken. Anthropic describes Code with Claude as designed for software developers, engineers and technical leaders who are building with AI, and it includes newcomers in that audience. In its words, "Whether you're just getting started with Claude or are an experienced builder, you'll find sessions tailored to your level." The intended audience is technical, then, but the sessions are meant to serve people at the start of their work with Claude as well as experienced builders.